# Questions about moving Claude Code conversations between terminals and the background

Pressing `←` or running `/background` turns a Claude Code conversation into a background session, which keeps running without a terminal and appears in agent view (`claude agents`, research preview). Releases v2.1.246 and v2.1.248 closed three gaps that put work at risk.

**Could a session's git worktree be removed while it was running?**
It could before v2.1.248. Backgrounding gave up the `git worktree lock`, which left the worktree open to cleanup or to `git worktree remove`. Version 2.1.248 made a session backgrounded with `←` or `/background` keep the lock for as long as it runs.

**Could two processes write to one conversation?**
That happened when a user resumed a stopped session's conversation in another terminal and then opened its row in agent view. Version 2.1.248 blocked the open with `Can't open — this session is running in another terminal`. It also labelled the row `Open in a terminal` rather than placing it under `Working`.

**Why did `/fork` sometimes produce an empty copy?**
Before v2.1.246, this occurred in a session that was itself a copy and had not yet recorded a new prompt. For example, a user starts a copy from the shell and runs `/fork` in it before sending any prompt:

```bash
claude --resume <id> --fork-session
```

The usual confirmation appeared, but the new copy had no conversation. The other affected cases were a `/fork` copy that the user had attached to and a session reattached after `←` or `/background` had moved it. Sending any of these sessions to the background with `←` or `/background` also lost the conversation. Version 2.1.246 made `/fork` copy the full conversation from them.